**Q: Our team keeps product manuals in a database and we fetch the relevant paragraphs ourselves. Does the Claude API have a proper way to feed those in so the answer points back to them?**

Yes, the `search_result` content block does this. It carries text that you retrieved yourself, which makes it the fit for RAG (retrieval-augmented generation: you look up passages, and Claude answers from them) with citations. Each block holds a source, a title, the passage and a citation setting. In the Anthropic Go SDK, one manual paragraph looks like this:

```go
anthropic.ContentBlockParamUnion{OfSearchResult: &anthropic.SearchResultBlockParam{
    Source:    "https://docs.example.com/manual/reset",
    Title:     "Factory reset",
    Content:   []anthropic.TextBlockParam{{Text: "Hold the power button for ten seconds."}},
    Citations: anthropic.CitationsConfigParam{Enabled: anthropic.Bool(true)},
}}
```

The block can go in a user message or inside a tool result, and the cited text comes back on each `TextBlock`'s `Citations`.